After a university's course-registration site crashed, Fatima, its platform lead, noticed that her draft review stopped at the first explanation and that its follow-up tasks belonged to nobody.

The postmortem template in the incident-response skill of Anthropic's Engineering plugin addresses both gaps. Its 5 Whys section starts from the symptom and questions each successive cause until the fifth question reaches the root cause:

```markdown
### 5 Whys
1. Why did [symptom]? → [Because...]
2. Why did [cause 1]? → [Because...]
3. Why did [cause 2]? → [Because...]
4. Why did [cause 3]? → [Because...]
5. Why did [cause 4]? → [Root cause]
```

Follow-up work goes in a table with four columns for action, owner, priority and due date:

```markdown
### Action Items
| Action | Owner | Priority | Due Date |
|---|---|---|---|
| [Action] | [Person] | P0/P1/P2 | [Date] |
```

Fatima puts the crash in as the symptom and answers each question in turn. Every task then gets a person, a priority of P0, P1 or P2, and a date.